**My script regenerated a webhook signing secret on the Claude API but never saved the output. I assumed I could just fetch the endpoint later and read it back. Can't I?**

No. For organization webhook endpoints (a beta feature of the Claude API), the new signing secret is returned once, in the response to the regenerate call, and no other response contains it. The value sits in the `signing_secret` field of that response.

Since the earlier secret stopped working the moment your script ran, you can call `POST /v1/organizations/webhooks/{webhook_endpoint_id}/regenerate_signing_secret` again, with `anthropic-beta: webhooks-2026-10-07`, and store the result this time. Change the script so that it captures `signing_secret` straight from the response body.